Pinning a Claude artifact puts it first in what members see among their organization's shared artifacts, while the people allowed to open it stay the same. Adding a pin and removing one are both reported in Anthropic's Compliance API feed at `GET /v1/compliance/activities`, where `claude_artifact_id` identifies the artifact concerned. The activity type that covers these changes is `claude_artifact_organization_pin_updated`.